AI Fluency for educators, a Claude Academy course, consists of 4 lessons and 1 quiz, with a listed length of 1.5 hours. That makes it the shortest of the three "Start here" courses in the Claude for higher education collection. In that time it helps faculty, instructional designers, and education leaders bring the 4D AI Fluency framework into their teaching work.